`search_codes` and `validate_code` are the two tools that the procedure-coding skill in Anthropic's anthropics/healthcare repository directs Claude to use for HCPCS Level II codes, which consist of one letter and four digits. Claude first calls `search_codes` with the name of the supply, device, drug or service and passes the encounter date as `as_of`. It then confirms the code with `validate_code`, supplying the same `as_of` date. Both tools belong to the `hcpcs_codes` MCP connector.